**Q: Our lockfile pins `@anthropic-ai/sdk` below 1.19. Any reason to bump it before copying in the Managed Agents reference custom tool loop?**

Yes, the upgrade is required. The TypeScript reference custom tool loop for Claude Managed Agents needs `@anthropic-ai/sdk` 1.19.0 or later. Version 1.19.0 is the first release with permission policies on custom tools, the feature under which a custom tool call carries an `evaluated_permission` such as `allow` or `ask` and can pause for approval.

The package installs with:

```bash
npm install @anthropic-ai/sdk
```

Since your project pins an older release, raise the pin to 1.19.0 or newer and confirm which version actually got installed before running the loop.